Requests to paths beginning with `/v1/vaults/{vault_id}/credentials` on Claude Models on Google Cloud (Anthropic managed) are authorized with vault permissions from Google Cloud IAM. Depending on the operation, the caller needs `vaults.get` (read), `vaults.update` (create, change, delete), `vaults.archive` (archive) or `vaults.verify` (check an MCP OAuth credential that the vault stores). Three more permissions, `vaults.create`, `vaults.list` and `vaults.delete`, authorize no credential route. Added together, the two groups give the full set of seven vault permissions in the `claude.googleapis.com` service.